**Which header turns on adaptive reasoning in Claude Code gateway traffic?**

*Q: I'm listing the beta values our gateway sees. Which one belongs to adaptive reasoning, and does an aliased model name avoid it?*

None of them belongs to it. Adaptive reasoning travels in the request body alone, without any beta header:

```json
"thinking": {"type": "adaptive"}
```

Claude Code includes this field for Claude Opus 4.6, Claude Sonnet 4.6, Claude Haiku 5.5, Claude Fable 5, and later models. An alias doesn't avoid it. A model name that Claude Code can't identify, which is typical of aliases defined on a gateway, is handled as a current model and gets the field too. Expect `thinking` with the `adaptive` type on those requests.